Not everything that can be written in a schema is accepted by Claude's structured outputs, the feature that shapes Claude's response to a JSON schema. Suppose a script generates a schema at runtime and passes it, untouched, in `output_config.format`. If that schema uses a feature the Claude API doesn't support, the call fails. The fix is to take the feature out before sending, and the status code that signals the problem is 400.